Students at a language school keep arriving in class with silent microphones, blank cameras or shaky connections, and the school's developer wants a separate check for each problem. The Zoom Probe SDK, which performs client-side diagnostics before users join, has calls for all three, as listed in the probe-sdk skill of the partner-built Zoom plugin for Claude (Anthropic's knowledge-work-plugins repository).

Targeted diagnostics use two calls: `diagnoseAudio` for audio and `diagnoseVideo` for video. The comprehensive network diagnostic is started with `startToDiagnose`, and its stats are streamed to the UI. In the skill's common lifecycle, the targeted checks are step three, after the page has requested media permissions and enumerated devices. The network diagnostic is step four, and the final report and readiness gates come after it.